### User profile responses that do not match the PHP SDK's types

When responses from the beta user profiles resource do not fit the types in the Anthropic PHP SDK, an old beta value on the request is one cause to check. Version 1.18.0 (2026-12-07) changed the resource's types to the newer set of fields, yet callers could still get the earlier format back, which those types left undescribed. Two beta values produced it: `user-profiles-2026-08-18` and `user-profiles-2026-09-04`.